To make Claude Desktop use Claude models on Amazon Bedrock, an administrator starts on an evaluation device and builds the settings inside the app. The provider choice comes first: **Bedrock** is selected as the **Inference provider** under **Connection**. The region and credential values then go into the **Bedrock credentials** card. All of this happens in the in-app configuration window of Claude Desktop on 3P (third-party inference), which is reached through **Developer > Configure Third-Party Inference…**.